The `list` and `delete` methods of `client.beta().organization().claude_tag().slack_channels()` list and remove Claude Tag Slack channels in the Anthropic Rust SDK. They belong to the beta namespace. `list(SlackChannelListParams)` calls `GET /v1/organizations/claude_tag/slack_channels`, and awaiting it returns `Page<BetaClaudeTagSlackChannel>`. `delete(SlackChannelDeleteParams)` calls `DELETE /v1/organizations/claude_tag/slack_channels/{id}` and returns `BetaClaudeTagDeletedSlackChannel`.

```rust
// params: SlackChannelListParams
client.beta().organization().claude_tag().slack_channels().list(params).await
// returns Page<BetaClaudeTagSlackChannel>
```